Entries of `type: "file"` in a Claude Managed Agents (beta) session's resources are capped at 999 per session. Each one references a file uploaded through the Files API by its `file_id`. A batch of 1,200 CSV files cannot all be attached to one session as file resources. For the `github_repository` resource type, a session may carry multiple repositories.